**Two credential properties on the C# client, and both could end up set**

*Inherited a service using the Anthropic C# SDK. Staging has a key, production gets tokens from federation, and some machines may have both. What goes where, and what happens with overlap?*

Each kind of credential has its own property on `AnthropicClient`. A Developer API key belongs in `ApiKey` (environment variable `ANTHROPIC_API_KEY`). An access token, for instance one that Workload Identity Federation issues, belongs in `AuthToken` (environment variable `ANTHROPIC_AUTH_TOKEN`). So staging would use the first and production, if you pass the token yourself, the second. On a machine where more than one credential source is available, the SDK's credential precedence determines which one wins, so check that order before relying on either.